A hand-written paging loop against the Claude Managed Agents beta API needs two pieces of information from each list response: whether more results exist and how to request them. One field supplies both on most list endpoints. A `null` value means that nothing is left and the loop can stop. Any other value is the cursor to send as the `page` query parameter on the next call. The field is named `next_page`.